Nadia designs interfaces at an education startup and does not write much code. When she wants to try a small change in the product, she finds that her laptop's setup differs from the engineers', and improvements one developer makes to their own environment never reach her.

Niteshift, a cloud agent platform in the Claude Marketplace, calls its answer "Development for All." The company says that a team sets up Niteshift once, and the dev environment, the configured space where code is built and run, is then standardized for the whole team. Because everyone shares that standard environment, Niteshift says any changes or optimizations immediately benefit every team member, "technical or not." By Niteshift's account, a designer like Nadia would gain from an engineer's improvement at once, without repeating that work on her own machine.